Treating each peak as open or closed, handling batch effects, producing a latent representation for clustering, and comparing accessibility between groups of cells are four needs in scATAC-seq (single-cell ATAC-seq) analysis. According to the scvi-tools skill in Anthropic's Bio-Research plugin, a single deep generative model covers all four: binary accessibility modeling, batch handling, a latent space and differential accessibility analysis. That model is PeakVI, and Python code reaches it in scvi-tools through the class `scvi.model.PEAKVI`.